Ken wants to spare users a login. When his property management tool sends a tenant to the account settings page, he plans a one-click link that opens the page already signed in.

Because his tool is a Model Context Protocol (MCP) server and the link would go out as URL mode elicitation (a request asking the client to send the user to a web address), that plan isn't allowed. Under MCP version 2026-07-28, a server MUST NOT provide a URL that is pre-authenticated to access a protected resource. The URL is handed to the client first, and a malicious client could use it to impersonate the tenant.

Ken sends an address that grants nothing by itself. His server must verify the identity of whoever opens it before accepting information, typically by using the MCP authorization server to identify the user through a session cookie or equivalent in the browser.